A `download_url` value for a Zoom recording requires Bearer token authentication and may redirect. The `build-zoom-rest-api-app` skill in the partner-built Zoom plugin (anthropics/knowledge-work-plugins) therefore says to always follow redirects. Its example sends the access token in the `Authorization` header and passes `-L` so that curl follows any redirect:

```bash
curl -L -H "Authorization: Bearer ACCESS_TOKEN" "https://zoom.us/rec/download/..."
```